**Checking for resizing before running inference**

To learn ahead of inference whether Claude would resize an embedded image, set `"transformations": { "oversized_image": "error" }` on its block and submit it to the Token counting endpoint. An image that is too large draws the same rejection it would get from the Messages API. This preflight works for embedded images only. URL and file ID images are refused by counting without being fetched, leaving the Messages request as their only check.